Every reply from Claude gets parsed twice in a Java tool that writes auction catalog descriptions. The first pass uses the SDK's classes. The second runs a separate JSON parser over the raw body, only to fish out one field that has no getter.

The second pass can go. In the Anthropic Java SDK, `_additionalProperties()` is the method for accessing undocumented response properties, meaning fields that the Claude API returned but that the SDK's typed classes don't describe. The name begins with an underscore. It exists because the SDK, while typed for convenient use of the documented API, also supports working with parts of the API that are undocumented or not yet supported. The developer keeps using typed accessors for documented fields and looks for the extra field through `_additionalProperties()`, which removes the duplicate parser from the tool.